A memory version in the beta Claude Managed Agents memory store API on Amazon Bedrock reports a digest, a size and a location for the memory as of that write. The 64-character lowercase hex SHA-256 digest is `content_sha256`, the byte count is `content_size_bytes`, and the location at write time is `path`. Redaction sets all three to `null`. A version whose `operation` is `deleted` has a `null` digest and size, while redaction is the stated condition for a `null` path.